# Questions and answers: retries, limits and stale state in the Claude Code 2.1.274 release

**What happens if Postgres is late when the Claude apps gateway boots?**
The gateway makes up to three attempts at the first connection before it exits, so a delay of a few seconds no longer ends the boot. The connect timeout is 5 seconds by default and can be lengthened with `store.connect_timeout_seconds`. If the database stays unreachable, the error names `store.postgres_url` and the configured timeout.

**What does a Claude Code on the web routine do without its owner's GitHub connection?**
It skips the run and keeps retrying for up to 72 hours. Before this release the routine was switched off at the first failed check. The same release gave cloud session diffs a "Compare against" picker for any branch, not only the base branch.

**What if Claude publishes an artifact from an older version?**
The publish is stopped before it is sent, and the newer page is provided to merge. In local sessions, a version published elsewhere does not start a turn anymore. A later Artifact tool result is how Claude learns of it.

**How often does Claude Tag repost its progress checklist in Slack?**
In busy threads, the live checklist is reposted at most every 15 minutes, and it is limited to 2,000 characters.

**Can guest handling be chosen when a channel is first added to Claude Tag?**
Yes. The Add channel and Add workspace forms in admin settings gained a Guests setting with four options: Inherit, Allow, Channel only and Restrict.